Claude in Chrome is the browser extension that lets Claude work on the page a user already has open in Chrome. Whether it starts out enabled depends on the organization. Team plans have it on by default. Enterprise plans also get it on by default, unless the organization has already disabled it. Organizations that have enabled HIPAA are the exception: the extension remains off for them until an Owner or Primary Owner switches it on in **Organization settings**.